Support chatbots built on Claude can be multilingual, with one chatbot serving customers in many languages. When the application lets a customer pick a language at runtime, that choice belongs in the system prompt rather than being left for Claude to infer. In the Python SDK, with the Messages API:

```python
client = anthropic.Anthropic()
language = "Italian"  # chosen by the customer

message = client.messages.create(
    model="claude-opus-5-6",
    max_tokens=1024,
    system=f"Always respond in {language}, regardless of the language the user writes in.",
    messages=[{"role": "user", "content": "How do I reset my password?"}],
)

print(message.content)
```

The same bot serves the next customer by changing the `language` value.